A build engineer named Tomasz keeps a helper that sorts repository names and lowercases them before sending them to Claude's access settings, because he fears that `Acme/Docs` and `acme/docs` count as different entries.

He can delete the helper. The Update Bundle Repositories endpoint in the beta Claude Tag API (`POST /v1/organizations/claude_tag/bundles/{bundle_id}/repositories`) ignores order and letter case in both of its lists. A Bundle grants Claude access to GitHub repositories, and the endpoint accepts two optional body parameters. `repositories` is for write access and takes entries in the forms a read returns. `read_only_repositories` is for read-only access, and each entry the update adds there has the form `owner/repo`.

```json
{
  "read_only_repositories": ["acme/docs"],
  "repositories": ["acme/api", "acme-labs/*"]
}
```

Tomasz does need to send each list complete, since either parameter is the whole replacement list.